**Planning a dashboard of active conversations**

A dashboard that enumerates server-held Claude conversations, displays their contents, or removes them on request can't be built on thread endpoints, because no API lists, reads, or deletes them. The feature in question is available on four platforms: Claude in Microsoft Foundry, Claude Models on Google Cloud (Anthropic managed), Claude Platform on AWS, and the Claude API. It is in beta on each and is called message threads.